**How do I count Claude tokens on Amazon Bedrock (bedrock-runtime)?**

*We've run Claude Sonnet 4.6 on bedrock-runtime for a while and now want input sizes before each call. What API should I be looking for?*

Look for Amazon Bedrock's `CountTokens` API. On Amazon Bedrock (bedrock-runtime), that is the route through which token counting is provided. Token counting means determining the number of tokens in a message before it is sent to Claude.

Claude Sonnet 4.6 is supported, so your current workload qualifies. The other models with token counting on bedrock-runtime are Claude Opus 4.6, Claude Opus 4.5, and Claude Haiku 4.5. If you later move to a model outside those four, token counting won't be available for it on bedrock-runtime.